**Questions and Answers: Crunched and Senior Dealmakers**

**What is Crunched?**
It is an AI Excel analyst, built on Claude, for Excel power users at consulting, investment banking, private equity and investment firms. The answers below draw on Anthropic's customer case study about the company.

**What appealed to senior dealmakers?**
The case study said that senior dealmakers across finance and consulting responded to the ability to pursue inherently valuable analyses economically, and to do so earlier and more comprehensively. These dealmakers constantly identify useful analyses that remain too expensive under tight deadlines and finite resources.

**What did this look like for investment bankers?**
With Crunched running on Claude Opus 4.5, bankers ran additional scenarios. According to the case study, those extra scenarios strengthened the recommendations that the bankers gave their clients.

**How does the company's CEO describe what Crunched does?**
Philip Borge, CEO and co-founder, said Crunched is "fundamentally changing how power users work in Excel." He continued: "Automating all grunt work, one pain point at a time, tailoring Crunched to each firms' specific needs."

**What does the tailoring that Borge mentions refer to?**
Crunched combines Claude with proprietary solutions and forward-deployed tailoring, which means adapting the product to each firm's own modeling and data integration needs. The case study contrasts this approach with generalist AI tools that are adding spreadsheet capabilities, and it describes Crunched as purpose-built for the top 1% of Excel power users in investment banking, private equity and consulting.